Dmitri looks after a community forum's website. This week he has two jobs for Claude: display members' formatted posts on a page, and update the automated workflow that builds the site. He would like a nudge if either change opens a door to attackers.

Both jobs match example warnings given for the Security Guidance plugin in the Claude plugin marketplace. For the page that shows posts, the plugin alerts about XSS risks, meaning cross-site scripting, when code uses `innerHTML` or `dangerouslySetInnerHTML`. For the build automation, it warns about GitHub Actions injection when workflow files are being edited. Dmitri does not have to ask for either check, because Security Guidance runs automatically before Claude's edits are applied. Its warnings are session-scoped, so he would see each of the two only once in a session.